**Q: So my coworker's Claude Code pops open a diff pane all by itself, and mine never does. What decides that?**

Claude Code's `diff` mod opens the pane on the main loop's first successful edit of a session, but only when three conditions hold. The fullscreen layout must dock it beside the transcript, file checkpointing must be on, and the terminal must be wide enough. The width needed is 144 columns if you never chose, and 110 if you kept the pane open before. A person who closed the pane is left alone.

A subagent's edit or a shell command never makes that first ask. Nothing opens by itself, either, where the surface drawing the session does not report its layout, or where the session started in no repository.